The `/explore-data` skill in Anthropic's data plugin (anthropics/knowledge-work-plugins) lists these profiling checks for numeric columns, which it also calls metrics:

```
min, max, mean, median (p50)
standard deviation
percentiles: p1, p5, p25, p75, p95, p99
zero count
negative count (if unexpected)
```

The negative count carries a condition, since it applies when negative values are unexpected in that column. These checks belong to the "Generate Data Profile" step of the workflow.